**Q: Sales tools that use Claude: how do Attention, Clay and Day.ai differ?**

The three products, all listed in the Powered by Claude directory on claude.com, cover different parts of sales work. Attention is an AI sales agent platform that automates post-call activities and scores conversations and opportunities, and its agents handle updates to the CRM (customer relationship management system). Clay is a GTM (go-to-market) development environment built around AI-powered data enrichment and automated workflows. Day.ai is itself a CRM, described as AI-native, and it combines a meeting assistant, a CRM and a knowledge base in a single solution.